The web search tool on the Anthropic API leaves the decision to search with Claude. As Anthropic described it at the May 7, 2025 launch, which covered Claude 3.7 Sonnet, the upgraded Claude 3.5 Sonnet, and Claude 3.5 Haiku, Claude uses its reasoning to determine whether a search would give a more accurate response when a request would benefit from up-to-date information or specialized knowledge. If a search would help, Claude generates a targeted search query, retrieves relevant results, analyzes them for key information, and answers with citations back to the source material.